Deciding who has access to which workspace in an Anthropic organization can be done in Terraform code, using the beta `anthropics/anthropic` provider. To define a workspace, write `anthropic_workspace`, and to give it members, write `anthropic_workspace_member`. For service accounts, `anthropic_service_account` defines the account and `anthropic_workspace_service_account` places it in a workspace. Federation has three types, `anthropic_federation_issuer`, `anthropic_federation_rule` and `anthropic_federation_rule_workspace`, and external keys use `anthropic_external_key`. A login or federation profile without the `org:admin` scope can't see service account or federation resources, so a plan that reaches them stops with an error.